Timestamps in epoch microseconds identified Agent Skill versions under the Claude API's `skills-2025-10-02` beta. When migrating, swap each stored one for the `id` of that version, or use `latest` as this Python example does:

```python
container = {
    "skills": [{"type": "anthropic", "skill_id": "xlsx", "version": "latest"}]
}
```

A third option exists for Anthropic Skills such as `xlsx`, which can also be referenced by catalog version. Any of these values goes in the `version` field of the Skill reference in a Messages request.